An accountant at a two-person practice is deciding whether an AI assistant can pull a client's crypto tax figures, holdings and data problems, and she asks for the exact list of what it can reach.

For clients on Summ, a service producing crypto tax reports, the answer is in the Summ connector's listing on the Claude marketplace. The connector gives an assistant direct access to a Summ account. Its tools for reports, tax and portfolio data include:

```
get_tax_report
export_report
get_tax_settings
get_portfolio
get_data_issues
get_amma_statement_status
get_dividend_reinvestment
get_pending_corporate_actions
```

Two further tools, `get_plans` and `get_summ_skill`, are listed as well. Judging by name, `get_tax_report` and `export_report` relate to the figures she wants, `get_portfolio` to holdings, and `get_data_issues` to problems in the records, while `get_tax_settings` relates to the settings that affect a calculation.